**`--add-dir` and CLAUDE.md files**

The `--add-dir` flag in Claude Code gives Claude access to additional directories outside the main working directory:

```bash
claude --add-dir ../shared-config
```

Access to a directory does not bring its instructions along. By default, Claude Code does not load the CLAUDE.md files found in directories added this way, so with the command above a `CLAUDE.md` inside `../shared-config` isn't loaded as instructions for the session.